Two siblings maintain a knitting-pattern converter. Mirela linked her Claude Max plan to their Claude Console organization and now wants proof that money arrived. Her brother can't find anything to link in his own claude.ai settings.

Mirela should look in the Console. The monthly API credits included with Max, Ultra, and Team plans appear in the **Promotional credits** section of the Billing page, `platform.claude.com/spending/billing`, along with the amount and the expiry date.

Her brother's case concerns eligibility. Subscribers who aren't eligible don't see API credits in their settings page. Free, Pro, and Enterprise plans don't qualify, new subscribers need 7 days on an eligible plan, and the plan must be active and in good standing. If he believes he qualifies and the API credits are still missing, he should contact support.